**Q: We're thinking of routing someone through a staffing agency so we carry no employment risk at all. Does the claude-for-legal worker-classification skill agree that this solves it?**

It doesn't go that far. According to the skill, part of Anthropic's employment-legal plugin, a temp via a staffing agency is on the agency's payroll and your company is the client, but co-employment risk exists if your company exercises day-to-day control. Where that is relevant, Claude is told to research the applicable joint-employer standard. The skill treats Vendor/SOW differently: that is a company-to-company engagement in which the worker is employed by the vendor entity, and the skill calls it the "cleanest structure if facts support it." The condition matters, since the label applies only when the facts back it.